An app that embeds a Zoom meeting can put its own button on the meeting toolbar, such as an Info button that calls the app's `showInfo()` function. The button is described by an object holding `text`, `className` and an `onClick` handler. With the Zoom Meeting SDK's Component View, as the Zoom plugin's Embed Meetings guide shows, such objects go in the `customize.toolbar.buttons` array.

```javascript
await client.init({
  zoomAppRoot: document.getElementById('meetingSDKElement'),
  customize: {
    toolbar: {
      buttons: [
        {
          text: 'Info',
          className: 'info-btn',
          onClick: () => showInfo()
        }
      ]
    }
  }
});
```